**I've drafted usage caps for our Claude Enterprise rollout. Can I just set them, or does somebody else need to look first?**

Caps and escalation make up the Spend decision, and it usually lands with someone other than the administrator holding the Owner role. You stay involved, but bring in a person who can commit budget for this rollout, such as a finance partner or the executive whose line item it is.

Take two things to that conversation: your proposed caps and the usage story behind them. Your company may never have had a role for owning Claude spend, so identify the person by their ability to commit the budget instead of searching for a matching job title.